An admin may need to see which Claude Tag settings apply in each Slack channel and trace the origin of every one. Anthropic lists that audit alongside two other tasks: storing the configuration in version control, and letting an approval workflow switch Claude on one channel at a time. All three are the uses Anthropic gives for the Claude Tag API, a beta for Claude Enterprise.